# Worked example: reading an end-to-end evaluation log

The Claude Cookbook's retrieval augmented generation (RAG) guide (July 2, 2024) prints a log while it evaluates a RAG system on 100 questions. This walkthrough follows one recorded run, with Claude 3 Haiku generating answers and Claude 3.5 Sonnet judging them against reference "correct answers".

**Step 1: find a verdict.** The judge replies to each comparison in XML of this shape, where `<is_correct>` is `true` or `false`:

```xml
<content>
<explanation>...</explanation>
<is_correct>true</is_correct>
</content>
```

**Step 2: read the explanation.** It reveals what the reference said. One verdict concerned the `index` field in streamed Claude API responses. Both answers explained that it identifies the content block to which a text delta (a streamed piece of text) applies, so that this block's content can be tracked and updated. The verdict was `true`. Another concerned time to first token (TTFT). Both answers described it as the part of overall latency that measures the time to generate a response's first token, and as important in evaluating model performance. That verdict was also `true`.

**Step 3: check the pace.** The progress bar showed roughly 5 to 6.5 seconds per question, and question 30 finished at 2 minutes 49 seconds. A full evaluation takes a while and may hit rate limits, depending on the usage tier.

**Step 4: check the running score.** The log reported:

```
Processed 30/100 questions. Current Accuracy: 0.6000
```

That equals 18 correct answers out of 30, and it is an interim figure rather than the final result. A re-run on current models will produce different absolute values.